A nightly job that Amara inherited at a hotel group pulls each employee's Claude cap, and it has started failing with status 400. The previous owner's fix was to retry, which changes nothing.

The job calls `GET /v1/organizations/spend_limits/effective` in the Claude Enterprise Admin API (public beta), where a 400 signals invalid input or an unmet precondition. The input causes are a malformed `user_ids[]` entry, more than 100 `user_ids[]` entries, or a `limit` outside 1–1000. The `page` cursor also triggers a 400 when it is invalid, doesn't match the current `user_ids[]`, or was issued by a different API version. After changing the filter, Amara must start again from the first page. Two messages point to the organization instead: "this endpoint is not supported for this organization type" means it isn't on an Enterprise plan, and "overage billing is not enabled for this organization" means usage credit billing is off.